**Safe calls that skip client approval in Claude Managed Agents**

A tool call in Claude Managed Agents can execute without your client being asked first, even when the tool is not set to `always_allow` (automatic execution). The server has judged that particular call safe and handled it just as `always_allow` would. For a custom tool, which your own application runs, the call is still sent to you and carries the mark `allow`. This is the "runs" outcome of the `auto` permission policy, set with `{"type": "auto"}`.